Lucia runs engineering for a writing-coach app in which thousands of people send requests to Claude through their phones. She wants every request tied to the person it was made for.

User profiles do this, and Claude for Foundation Models supports them. The package is a beta Swift bridge between Claude and Apple's Foundation Models framework, targeting the OS 27 betas. The work starts on her backend, which creates one profile per user with the API's user profiles endpoints (`/v1/user_profiles`). The backend stores each profile's ID with the user and passes that ID to the app. The app then supplies it when creating the model:

```swift
ClaudeLanguageModel(name: .opus5_5, auth: auth, userProfileID: profileID)
```

Here `auth` is the app's credential mode, such as `.appAttest(clientID:)`, `profileID` is the value received from the backend, and `.opus5_5` is the constant for `claude-opus-5-5`. The API checks the ID, and an unknown one fails the request.